**Troubleshooting entry: 400 errors caused by the `thinking` parameter in the Claude API**

The `thinking` request parameter configures extended thinking, where Claude reasons before answering. Its valid shapes depend on the model. In the TypeScript SDK, catch the rejected request as `Anthropic.BadRequestError`, then find what was sent in the list below.

**You sent `budget_tokens`.** This fixed thinking budget has been removed on Fable / Mythos 5/5.1/5.2, Opus 4.7+ and Sonnet 5+, and those models answer it with a 400. Claude Haiku 5.5 also returns a 400 for it, because it supports only adaptive thinking, which is on by default. Opus 4.6 and Sonnet 4.6 treat the parameter as deprecated, not removed. Replace the budget with `thinking: { type: "adaptive" }`.

**You sent `{ type: "disabled" }` to Claude Opus 5.6, Claude Sonnet 5.6 or Claude Opus 5.5.** Thinking cannot be switched off on these models, and lowering effort does not make the request valid: the 400 occurs at every effort. A thinking budget fails too. Omit `thinking`, or send `{ type: "adaptive" }`, which means the same.

**You sent `{ type: "disabled" }` to Claude Opus 5.** Check `output_config.effort`. Claude Opus 5 allows disabling only when effort is `high` or lower, and `xhigh` or `max` produces a 400. Reduce the effort or keep thinking on.

**You are calling an older model.** Older models use the budget form, so check its two limits:

```typescript
const response = await client.messages.create({
  model: MODEL_ID, // an older model that uses a thinking budget
  max_tokens: 16000,
  thinking: { type: "enabled", budget_tokens: 4000 },
  messages,
});
```

`budget_tokens` must be at least 1024 and less than `max_tokens`. A budget of 512 breaks the first rule, and 16000 would break the second here.